A market intelligence professional hears that a rival has bought another company, and the board wants to know what the deal means for the business. Lorenzo Larini, CEO of IDC, described this case in Anthropic's October 28, 2026 article about IDC Quanta, IDC's technology intelligence platform. He said the assessment used to mean "spending hours pulling multiple reports, synthesizing the findings, and turning them into an executive-ready brief." Now, he said, the professional can open Claude, ask what the acquisition means for their business, and "get a board-ready analysis in minutes, grounded in IDC’s research and more than 15 billion data points." Larini also gave IDC's reason for the integration: "We brought IDC Quanta into Claude because that’s where many of our customers already work."